Chen leads a small team at an events company and has outgrown toy bots. He needs staff to add, view, finish and remove work items from Zoom chat, and he wants to see how a complete application is put together.

The sample selection guide in the Team Chat samples reference of the Zoom plugin for Claude recommends Zoom's task-manager-sample for developers who want a full CRUD application, need complex state management or want to see production architecture. CRUD means create, read, update and delete. The sample covers those four operations on tasks, plus task assignment, due date tracking, status management and persistent storage. In its pattern, a `create task` command arrives as a `bot_notification` event, while `view_task`, `complete_task` and `delete_task` action values arrive as `interactive_message_actions`. The plugin rates it Advanced; the repository is https://github.com/zoom/task-manager-sample.